`client.messages.stream(...)` is the replacement for streaming Text Completions in the `anthropic` Python SDK 1.x. A 0.x call to `client.completions.create()` with `stream=True` cannot run on 1.x, because the completions method has been removed. The ported code calls `client.messages.stream(...)` instead and reads the generated text from the stream's `text_stream`.